Forty test rows, each holding the same long paragraph of instructions with one sentence changed: that is how Mei, a developer at a trivia app, stores her Claude tests. Any edit to the instructions means editing forty cells.

The Claude Cookbook recipe "Building evals" (March 3, 2024) describes a tidier design for an eval, a scored test of model output. The input column often holds only the variable inputs, which are fed into a prompt template at test time. In the recipe's Python example, a row stores just the changing statement and its expected result:

```python
{"animal_statement": "The animal is a human.", "golden_answer": "2"}
```

The shared instructions about counting legs live once in the template. If Mei splits her sheet this way, she can revise the instructions in one place and rerun all forty rows against the new wording.